An offboarding script for Claude Enterprise might find a departing employee in the member list, sign them out everywhere (a beta capability), and remove them. The lookup step falls under `read:members`, the Admin API user management scope that also covers invites, roles, and role permissions. The sign-out and removal fall under `write:members`, which additionally handles role changes and creating or withdrawing invites. The script's Enterprise Admin API key therefore carries both.